During code review, an engineer at a logistics firm notices that a colleague's Zoom integration accepts incoming event notifications without checking their signatures. He asks what value the check needs and where it comes from.

The answer is in the RTMS reference of the partner-built Zoom plugin for Claude, in the repository anthropics/knowledge-work-plugins. It lists a secret token used for event signature verification and marks it as required when validating events. The reference gives two names for the variable: `ZOOM_SECRET_TOKEN` or `WEBHOOK_SECRET_TOKEN`.

To get the value, the colleague opens Zoom Marketplace and goes to Event Subscriptions -> Secret Token. She then stores it in the `.env` file under one of the two names:

```
ZOOM_SECRET_TOKEN=your_secret_token
```